**What do I actually get by paying for Claude Pro instead of staying on Free?**

The Claude Pro plan, Anthropic's paid chat plan for individual consumers, adds these benefits among others:

- **More usage per session** than the Free plan allows.
- **Priority access** to Claude during high-traffic periods.
- **Early access to new features** that help you get more out of Claude.

Two qualifications matter. More usage doesn't mean unlimited usage, since Pro still has a five-hour limit and a weekly limit. Priority access isn't an uptime promise either, because Anthropic doesn't guarantee uninterrupted service. Pro is currently available in certain supported locations.